# How to use the creator's identity in a wrapper script

Wrapper scripts run inside a Claude Code self-hosted environment session before Claude starts. Self-hosted environments are in public beta on Team and Enterprise plans.

**1. For a label, read the ready-made variable.** `CCR_SESSION_ACCOUNT_EMAIL` contains the creator's email, extracted from the session token without verifying its signature. That suits a commit trailer. It must not decide who gets access to anything.

**2. For a checked identity, decode the token.** This command verifies the signature and expiry of `CLAUDE_CODE_SESSION_ACCESS_TOKEN` and prints the creator's subject:

```bash
"$CLAUDE_RUNNER_CLAUDE_BIN" self-hosted-runner decode-token | jq -re '.act.sub'
```

It doesn't check `iss`, `aud` or `ccr:role`, so compare those yourself when an auth decision depends on them.

**3. Don't insist on an email.** The `act.email` claim appears only when an address was recorded at session creation. Key identity on `act.sub`, and read `act.email` when it's there and you need an address.

**4. For a downstream service, pass the token itself.** A service that needs its own cryptographic proof, instead of relying on the runner's environment, should receive the JWT as a bearer credential:

```bash
curl -H "Authorization: Bearer $CLAUDE_CODE_SESSION_ACCESS_TOKEN" "$SERVICE_URL"
```

`SERVICE_URL` stands for your own service's address. Plain creator variables remain the right input for orchestrator-side choices such as picking a machine image.

**Warning.** A valid token names the user or service identity behind the session, but it doesn't amount to that creator logging in. Code that Claude runs, along with the tools and MCP servers that the session launches, can read the variable and present it too.